**Building the setup script for our worker machines. For memory stores on self-hosted Claude Managed Agents, which folders am I responsible for, and which does the SDK handle?**

You own exactly one, the parent directory. Create it and give the worker's user ownership before the worker starts:

```bash
sudo mkdir -p /mnt/memory && sudo chown "$USER" /mnt/memory
```

Everything beneath it belongs to `EnvironmentWorker`, the Python, TypeScript or Go SDK worker. It makes each store's directory when a session starts and removes it when the session ends. Don't pre-create those per-store directories, even empty ones: if something already exists at a store's path, the worker refuses the work item. The host itself must be POSIX, meaning Linux or macOS.